**How to Plan the Charts for the First Seventeen Pages**

These steps apply to an equity research initiation report built from the template in the initiating-coverage skill, which belongs to the equity-research plugin in Anthropic's anthropics/financial-services repository.

**Start from the total.** The template targets 20-30+ charts across the whole report. Its critical principle is that charts are embedded within the text rather than gathered on separate pages, and that every page other than the table of contents has at least one chart or table.

**Prepare three charts for page 1.** Draw a line chart of the revenue or ARR (annual recurring revenue) growth trajectory, with historical and projected figures. Add a multi-panel dashboard of key metrics. For the third, show either market positioning or margin progression.

**Prepare three more for pages 3-5, Investment Thesis & Risks.** Use a stacked area chart for growth and opportunity in the TAM, the total addressable market. Build the competitive positioning matrix as a 2×2 with bubbles. Show the margin expansion pathway as a waterfall or a line.

**Prepare 6-8 charts for pages 6-17, Company 101.** The template lists eight:

- business model diagram, as a flow chart
- company timeline, laid out horizontally
- funding history, as a bar chart with a valuation line
- organization chart
- product portfolio matrix
- customer segmentation, as a pie or tree map
- geographic revenue breakdown
- customer cohort retention

**Place each chart beside the text that it supports.** Then check each page for a chart or table.